**Headers of the Get Skill endpoint**

Get Skill (`GET /v1/skills/{skill_id}`), a beta endpoint of the Claude API that retrieves one skill, lists three headers, each marked optional:

- `anthropic-version`, a string
- `anthropic-beta`, an array of `AnthropicBeta` values
- `anthropic-workspace-id`, a string

The example requests for the Claude API, Claude Platform on AWS, Google Cloud (Anthropic managed) and Microsoft Foundry all set the first of these to `2026-10-21`.